The bill for a theater box-office assistant spikes whenever a show goes on sale. At that moment the code rewrites the `tools` list in the middle of each open chat to include a seat-reservation tool. The tool list sits at the very front of the prompt prefix, so any edit to it invalidates the entire prompt cache. For that reason `tools` normally stays fixed for a conversation's lifetime.

Mid-conversation tool changes, a beta feature of the Claude API, let the application add and remove tools between turns while the cached prefix survives. The developer leaves `tools` untouched and appends a system-role message holding a `tool_addition` or `tool_removal` block to `messages[]`. The request needs the beta header `inline-tools-2026-09-15` or `mid-conversation-tool-changes-2026-07-01`; Bedrock Mantle and Vertex offer only the second. The assistant runs on Claude Opus 5.5, which supports the feature. Claude Sonnet 5 does not.